The "Organization and access" page in Claude Enterprise organization settings is only partly unlocked by the Identity & Access admin permission, at View or Manage. A member whose role is "Custom" gets single sign-on (SSO/SAML, group mappings, provisioning), verified domains and domain memberships, IP allowlist, session settings, restrict organization creation, and organization merger requests. Other sections on the page, like the organization name, default capability settings, and the organization-wide system prompt, still require the Owner role.